Every time Graciela describes a family trip to her AI application in a free-form paragraph, she forgets something. One day it's the budget, another day the return date, and the planning goes differently on each attempt.

If the application is connected to a travel server that offers a Model Context Protocol (MCP) prompt, she has a steadier route. A prompt is a reusable, structured template that the user invokes explicitly. Compared with unstructured natural language, it works in three steps:

1. She selects the "Plan a vacation" template.
2. She gives structured input: New York to Barcelona, June 15-22, $3000, 2 travelers, interested in beaches, architecture, and food.
3. The workflow executes consistently, based on the template.

The template's arguments show her what to supply. Origin, destination, departure date and return date are required, while budget, travelers and interests are optional.